Voice dictation in quick entry, part of Claude Desktop on Mac, turns speech into a message for Claude. It needs macOS 14 or later and the voice shortcut, which is off by default, to be enabled. Press Caps Lock to start and speak; the words are transcribed in real time. Press Caps Lock again to stop, review the transcribed message, and click the arrow to send it.